The gopls-lsp plugin, Anthropic's Go language server plugin for Claude Code, supports files with the `.go` extension. That extension is the single entry under the "Supported Extensions" heading of the plugin's README in the claude-plugins-official repository. The plugin's code intelligence, refactoring, and analysis are therefore meant for Go code stored in `.go` files.